**Q: I'm setting up Claude Code on a fresh Windows laptop. I have to install Git for Windows first so it has Git Bash, right?**

A: Not since version 2.1.120. That Claude Code release dropped Git for Windows (Git Bash) as a requirement on Windows. When Git Bash is absent from the machine, Claude Code uses PowerShell as its shell tool, which is the tool it runs shell commands through. The requirement did exist before 2.1.120, so advice to install Git Bash first describes earlier releases. The PowerShell fallback added in 2.1.120 applies specifically to the case where Git Bash is missing.